**How to find the trace behind a Message Batch result**

When the Claude API processes a request in a Message Batch, it emits an OpenTelemetry span named `anthropic.messages.create`. The API is the span's source. These steps lead from an entry in the batch's results to the matching telemetry.

1. **Search by attribute.** The span has no parent, so walking down from another span won't reach it. Filter on `anthropic.message.batch.id`, the ID of the batch that contains the request.

2. **Narrow to one request.** Add a filter on `anthropic.message.batch.request.custom_id`. Its value is the request's `custom_id`, the same label that identifies the request's entry in the batch's results.

3. **Expect more than one match.** The API can process a request more than once. Each attempt can produce a span, and each such span is in a trace of its own.

4. **Read the outcome from the results.** An attempt that failed and was retried can show the status `ERROR` although the request succeeded later. The batch's results hold each request's outcome.

5. **Pick the trace with the content.** With Full content, the setting under which spans include content attributes, the reply and the content on tool spans are only in the trace of the attempt that produced the result.

Some filters that work for ordinary Messages requests find nothing here. A batch request's span has no `user.id` and no `anthropic.request.service_tier`, and `error.type` is the only one of the request span attributes that it keeps. Otherwise it matches the API's regular `anthropic.messages.create` span.